**Putting a name to a federation rule change made outside Terraform**

Your plan shows that a federation rule was switched off in a workspace you declared, or `terraform plan -refresh-only` lists a workspace in `workspace_ids` that nobody added through the Anthropic Terraform provider. The next question is who did it. Look in the Compliance API, where each such disable or enable is recorded together with who made it. That record is especially useful for an added workspace, because once an apply has saved the new list in state, later plans stop showing it.